Before a platform can mark a Claude platform request as made for a particular end customer, it needs an ID that stands for that customer. The ID comes from registering the customer, one at a time, in the User Profiles API. Registration is done with the Create User Profile endpoint:

```
POST /v1/user_profiles
```